Before borrowing an automated triage workflow, a platform engineer wants to know which shell commands it is permitted to run. He opens `.claude/commands/dedupe.md`, the duplicate-finding command in the anthropics/claude-code repository, and reads the frontmatter, the block of settings between `---` lines at the top of the file:

```
---
allowed-tools: Bash(./scripts/gh.sh:*), Bash(./scripts/comment-on-duplicates.sh:*)
description: Find duplicate GitHub issues
---
```

The `allowed-tools` line names two Bash tools, and both are scripts in the repository. The first, `./scripts/gh.sh`, is the GitHub script that Claude uses to view, list and search issues. The second, `./scripts/comment-on-duplicates.sh`, is the comment script that posts the duplicates at the end. Those two match the work the command describes, and its notes repeat the limit in words by telling Claude to use no other tools.